**Why a Claude Enterprise role can't expand connector access**

A custom role in Claude Enterprise can give a group of members narrower connector access than the organization allows overall, but never broader access. If a team needs something beyond that ceiling, a role grant alone won't provide it. The ceiling is the organization-wide tool policy, which admins should check in Organization settings > Connectors before setting connector permissions on their roles.